**Lab exercise: a vault's first and last call in Java**

This exercise uses the Anthropic Java SDK to create a Claude Managed Agents vault, label it and archive it. A vault is the container for the credentials that a session uses with MCP servers. The calls are in the SDK's beta namespace.

*Step 1: imports.* `VaultCreateParams` comes from `com.anthropic.models.beta.vaults`, and `JsonValue` comes from `com.anthropic.core`. This lab adds no credentials, but note where those classes live for later. `CredentialCreateParams`, `CredentialUpdateParams` and the four MCP OAuth parameter classes (create, refresh, update and refresh-update) are one package deeper, in `com.anthropic.models.beta.vaults.credentials`.

*Step 2: run the program.*

```java
import com.anthropic.client.okhttp.AnthropicOkHttpClient;
import com.anthropic.core.JsonValue;
import com.anthropic.models.beta.vaults.VaultCreateParams;

var client = AnthropicOkHttpClient.fromEnv();

var metadata = VaultCreateParams.Metadata.builder()
    .putAdditionalProperty("external_user_id", JsonValue.from("usr_abc123"))
    .build();

var vault = client.beta().vaults().create(VaultCreateParams.builder()
    .displayName("Alice")
    .metadata(metadata)
    .build());
System.out.println(vault.id());

client.beta().vaults().archive(vault.id());
```

*Step 3: read it back.* Find the line that sets the display name, "Alice". Then look at the metadata builder. Each entry goes in through `putAdditionalProperty(key, value)`, and the value is wrapped by `JsonValue.from(...)`. The entry shown records `usr_abc123`, an ID from your own user database, so that the vault is linked to that person. The final line retires the vault, and its only argument is the vault's ID.

*Step 4: change it.* Swap in a display name and a user ID from an application of your own. Keep the `JsonValue.from(...)` wrapper around the new ID, and remove the `archive` line if you want to go on using the vault.